**Does every Anthropic SDK include the tool runner? I'm choosing a language for a Claude agent and leaning toward Rust.**

Rust is an exception: its SDK has no tool runner, so Rust developers write the manual tool-use loop. That means your own code handles Claude's tool calls, the tool results, and the conversation management that the runner would otherwise automate.

The tool runner, which is in beta, ships in the Python, TypeScript, C#, Go, Java, PHP, and Ruby SDKs. The manual loop is also the recommended route in those languages when an agent needs human-in-the-loop approval, custom logging, or conditional execution.